**What single question should decide between `limited` and `unrestricted`?**

*I'm writing a team guideline for Claude Managed Agents cloud environments and want a rule that fits on one line.*

Ask whether you can name the agent's destinations before it runs. An environment is the sandbox configuration that sessions use, and its networking mode controls where sandbox code can connect. When you can write the hosts down, choose `limited` and list them explicitly in `allowed_hosts`, which reduces the risk. Keep `unrestricted` for agents that must reach sites nobody can list in advance, because it opens any internet host except those on a general safety blocklist. An agent that talks to two known APIs gets `limited`. Managed Agents is in beta and uses the `managed-agents-2026-04-01` header.